Ilse, a network administrator at a robotics company, notices that one engineer still calls the model provider straight from his laptop with a personal credential, weeks after the company routed Claude Code through its own service.

That is expected behavior for the Claude apps gateway, which doesn't enforce that it is the only route to a model. Any developer holding their own credential can still reach the provider directly. Closing the path is a network policy decision, for example blocking egress to `api.anthropic.com` from everything except the gateway.

The block has a side effect. Claude Code's WebFetch domain safety check calls `api.anthropic.com` from each developer's machine, so the egress rule breaks it. Ilse disables that check by adding this setting to the managed policy:

```yaml
skipWebFetchPreflight: true
```